An outside auditor has been assigned to review several funds whose records live on Carta, and on her first morning she wants to know where to begin and how to collect the paperwork. The carta-audit skill, part of the Carta Investors plugin on the Claude marketplace, handles fund audit documents on Carta. It serves either an auditor or a GP (general partner), so the fund's own managers can use it too. The skill is triggered by requests to start or set up an audit, and its description gives two sample phrasings: "start my audit" and "which funds can I audit". A request to download, export or zip a fund's audit documents also triggers it. The auditor can ask the second question first, then request a zip of one fund's audit documents.